**Before I lean on AI for lesson prep, what weak spots should I know about?**

Four current limitations of generative AI are highlighted in Claude Academy's AI Fluency for K-12 Educators course:

- **Knowledge cutoff dates**, which mean that time-sensitive information, such as a recently revised standard, may be stale.
- **Potential for hallucinations**, such as recommending a book or curriculum that does not exist.
- **Context window constraints**, meaning limits on how much material the AI can work with at once.
- **Challenges with complex reasoning.**

These come on top of generative AI's tendency to sound confident when it is wrong. Spot-checking suggested resources and verifying anything recent or local addresses the first two weak spots directly.